**Go SDK, Claude API: how do I detect a 429, and how do I know whether it's the monthly spend cap?**

Extract the `*anthropic.Error`, then compare either its HTTP status or its error code. An error code is the value in `error.details.error_code` that names one specific cause. On the Messages API, a 429 caused by the monthly spend cap carries `enforced_spend_limit_reached`.

```go
var apierr *anthropic.Error
if errors.As(err, &apierr) {
	switch {
	case apierr.ErrorCode() == anthropic.ErrorCodeEnforcedSpendLimitReached:
		// spend cap reached
	case apierr.StatusCode == http.StatusTooManyRequests:
		// any other 429
	}
}
```

`StatusCode` is a field, while `ErrorCode()` is a method. The Anthropic Go SDK defines a separate constant for every error code, so compare against the constant. Some APIs, such as Claude Managed Agents, return the spend-cap 429 without a code.